Merging PDFs, splitting them and compressing them correspond to the tools `pdf_merge`, `pdf_split` and `pdf_compress`. Deleting pages, rotating and resizing correspond to `pdf_delete_pages`, `pdf_rotate` and `pdf_resize`. These six tools for manipulating PDF files and pages are available to Claude Desktop by way of the Avanquest PDF API, and they are part of the Claude marketplace plugin called the Avanquest PDF API Extension.